**Design note: what every MCP request carries, and what the server asks for later**

SEP-2575 ("Make MCP Stateless", created 2025-06-18) is a Final Model Context Protocol proposal, preserved as a historical record rather than as the current specification. Removing the initialization handshake raised a question: which client details belong on each request?

The proposal keeps the set small. Each request's `_meta` (`RequestMetaObject`) has three required fields: `io.modelcontextprotocol/protocolVersion` (a string), `io.modelcontextprotocol/clientInfo` (`Implementation`) and `io.modelcontextprotocol/clientCapabilities` (`ClientCapabilities`). Two fields are optional: `io.modelcontextprotocol/logLevel` (`LoggingLevel`) and the existing `progressToken`.

Roots were deliberately excluded. A root list can be large, and repeating it on every request would conflict with "pay as you go", the principle that overhead appears only when a feature is needed. Servers that need roots MUST request them with `ListRootsRequest` through MRTR, the SEP-2322 mechanism for embedding server-to-client interactions in responses.

Fetching roots is one of three such interactions, along with sampling and elicitation. None is sent as an independent request. The server places input requests inside an `IncompleteResult`, which it returns from specific request paths such as `CallTool`, `GetPrompt` and `ListResources`. The client satisfies those input requests and then retries its original request.

This choice also limits what a response stream contains. Over HTTP, any response MAY be an SSE stream with `Content-Type: text/event-stream` in place of a single JSON object. The only independent messages on it are notifications, for example `notifications/progress` and `notifications/message`, and the final result follows them.